**Streamable HTTP: origin of the transport**

Streamable HTTP is a transport of the Model Context Protocol (MCP) in which a client sends JSON-RPC messages to a server over HTTP. It first appeared in protocol version 2025-03-26. Its purpose at introduction was to replace an older transport, HTTP+SSE (HTTP with Server-Sent Events), which belonged to protocol version 2024-11-05. Streamable HTTP is still defined in revision 2026-07-28, although that revision changed parts of its behavior.